# Self-check: automatic and information-only controls

Test your understanding of how the Security posture page in claude.ai words and handles attestations, the values that members save on controls. Answers follow each question.

**1. A refusal message mentions an "accepted risk" and a "reason." Is it a third kind of comment-related refusal?**
No. The page has two such messages, one for a comment that the organization cannot see and one for a comment that could not be loaded. For an accepted risk on an automatic control or an information-only control, both swap "attestation" for "accepted risk" and "comment" for "reason."

**2. Who may clear an attestation, and where is the command?**
A member who can attest on the page may clear. **Clear attestation** sits in the control's details, in the actions menu that ends the attestation's line. Clearing deletes the comment, and this cannot be undone.

**3. An ended attestation on an information-only control has no actions menu. How is it cleared?**
With the trash-icon button shown in the menu's place. An ended attestation on an automatic control looks the same, and some other attestations have the button too.

**4. A Failed attestation on an automatic control carries a note that it is not in effect because the control's check passes. You earlier saw that a comment couldn't be loaded. Does the confirmation add "Clearing also deletes any comment that couldn't be loaded."?**
It does not. In this case the confirmation ignores which refusal message appeared. It warns that any comment saved with the attestation will be deleted and that clearing cannot be undone.

**5. What changes in question 4 if the value is Accepted risk?**
The same exception applies, with "reason" replacing "comment."